A pet-food maker's Python tool uses a thread pool to open one plugin to many teams at once. A few calls come back with `503`, and those teams never get the change.

When several installation-setting writes for the same plugin reach the Plugins API (Claude Enterprise) at the same time, the server handles them one after another and can answer some with `503` instead of applying them. The remedy is to send them one at a time, with an Enterprise Admin API key holding `write:plugins`:

```python
client = anthropic.Anthropic()

setting = client.organization.plugins.installation_settings.update(
    "rbac_group_01F3xQqQzXyWvUtSrQpOnMlK",
    plugin_id="plugin_01Hq3vX8kZcN2mB7pR4tY9wL",
    installation_preference="available",
)
```

Each call sets one group's value on an organization-owned plugin, so a plain loop over group IDs replaces the pool. This `503` carries `x-should-retry: true`, and the write is safe to repeat after waiting a second or two.